A member of a Slack channel who wants a scheduled task stopped does not have to be the person who created it, and seeing the schedule or adding a new task is equally open: anyone in the channel can simply ask Claude. The task itself operates with whatever access the channel has, regardless of what its creator can reach. These are the rules for a Claude Tag routine, which is a scheduled or run-once task Claude performs on its own.